Marisol manages three bakery branches and wants her partners to see weekly sales in charts that they can click through, but nobody in the business runs a web server. The build-dashboard skill fits her case. It belongs to the Data Analyst plugin, named `data`, in Anthropic's GitHub repository anthropics/knowledge-work-plugins. The skill builds one self-contained, interactive HTML dashboard with charts, filters, tables and professional styling, and the file opens directly in a browser with no server required. The plugin is designed primarily for Cowork, Anthropic's agentic desktop application, and also works in Claude Code. She installs it with:

```
claude plugin marketplace add anthropics/knowledge-work-plugins
claude plugin install data@knowledge-work-plugins
```

She then calls the skill with a description of what she wants, optionally followed by where the data comes from:

```
/build-dashboard <description of dashboard> [data source]
```